# Questions and answers: getting Claude Tag to take on work in a Slack thread

**A card in my thread says "From Claude, only you can see this." What is it?**
That is a private suggestion from Claude Tag, which is Claude in Slack. It describes something Claude offers to do for you, and nobody else in the channel can see it. You answer with **Yes, do it** or **No thanks**.

**Will my coworkers find out if I accept?**
Yes. After **Yes, do it**, the card goes away and a message that everyone in the thread can read says you accepted the suggestion and quotes it. Claude treats the suggestion as a request from you and begins the work in that thread.

**What happens if I decline?**
**No thanks** makes the card disappear, and Claude posts nothing.

**I came back two days later. Can I still accept?**
No, a suggestion expires after a day. An @-mention of Claude in the thread is how you get the work done after that.

**The thread began with an alert from a bot. Can Claude work from it?**
It can. Claude reads bot-posted messages as context, so it can answer from the alert when a person asks about it. To have it act on the alert, mention Claude in the channel or reply in the alert's thread:

```text
@Claude triage this
```

**Can Claude check the channel regularly instead?**
Set up a routine, which is work Claude runs on a schedule. It can check the channel and post what needs attention.